**Combining arguments in `claude_args`**

The `claude_args` input of the Claude Code GitHub Action can carry several Claude Code CLI arguments at once. List them one after another in the same quoted string:

```yaml
claude_args: "--max-turns 5 --model claude-sonnet-5 --mcp-config /path/to/config.json"
```

This line does three things for the run. It caps the conversation at 5 turns, selects the `claude-sonnet-5` model, and points Claude Code at an MCP configuration file at `/path/to/config.json`. The key belongs under `with:` in the `anthropics/claude-code-action` step.